**A check that broke after switching to a newer Claude model**

A recipe app routes tool calls by looking for the text `crème` in the serialized arguments that Claude sends through the Claude API. The team adopts a newer Claude model, and the lookup starts to miss. A string comparison failure of this kind comes from escaping: model versions differ in how they escape Unicode characters and forward slashes. Decoding the arguments first solves it. In JavaScript the call to use is `JSON.parse()`, and the Python counterpart is `json.loads()`.

```javascript
const serializedInput = '{"ingredient":"cr\\u00e8me"}';

const args = JSON.parse(serializedInput);
console.log(args.ingredient === "crème"); // true
```